**Q: I noticed the research agent in the Chat SDK × Managed Agents quickstart has no shell. I'm guessing that's deliberate, because it reads random websites?**

Yes. The agent reads arbitrary, untrusted pages, and a prompt-injected page plus an auto-approved shell plus open egress (outbound network access) is an exfiltration path. The chat UI also has no approval surface to gate tool calls. So `setup/create-agent.ts` disables bash, and the brief runs on web search, web fetch and the file tools:

```ts
configs: [{ name: "bash", enabled: false }]
```

The quickstart's `skill.md` advises re-enabling bash only where a human can approve tool calls. That takes a client that answers `user.tool_confirmation`, together with this policy:

```ts
permission_policy: { type: "always_ask" }
```